**Edge case: my Access Transparency verifier ends up with zero required keys. Nothing failed, so does the checkpoint pass?**

It must be rejected. An empty set of required keys, which can happen when your verifier supports none of the algorithms, is a rejection case for the transparency log (beta). Required keys are taken from those Anthropic's Published key fingerprints table lists as signing on the fetch date.

Reject a newly fetched checkpoint, the log's signed statement of its contents, when any of these is true:

- A required key is absent from the key set that the Compliance API returned.
- A required key has no signature line, or has a signature that fails verification.
- No key is required at all.